The Voluum plugin for Claude lists six archive tools: `archive_affiliate_networks`, `archive_campaigns`, `archive_flows`, `archive_landers`, `archive_offers` and `archive_traffic_sources`. Its tool list also includes `clear_integration_mappings`. The plugin connects Claude to Voluum, a performance-marketing tracking and analytics platform, and the archive tool names cover affiliate networks, campaigns, flows, landers, offers and traffic sources, each written in the plural.